An integration engineer at a hotel group types a subsidiary's short name into the query string of a connector lookup and gets a 400. With a different value he gets a 404, and he wants to understand the difference.

He is calling the Claude API's Get Connector endpoint, `GET /v1/organizations/connectors/{connector_id}`, with a `read:org_audit` key created for all of the parent's linked organizations. The `organization_id` query parameter takes the organization's UUID or its `org_`-prefixed ID, and a value that is neither returns a 400. A 404 comes back for an organization that is not a child of the key's parent, or one where the Connectors API is not available.

That API is in beta and available to Claude Enterprise organizations only, not to Claude Platform (Claude Console) organizations or those with HIPAA readiness enabled. Omitting the header `anthropic-beta: ce-connectors-2026-09-16` also returns `404`.